Fallback credit is a beta feature for developers who write their own retry after a refusal, as opposed to relying on server-side fallback. For a request refused by Claude Opus 5.6, fallback credit applies to three models: Claude Opus 5.5, Claude Opus 5, and Claude Opus 4.8. These are the same three models that server-side fallback can retry on.